Passing a conversation through a different JSON library can rearrange object keys or turn the number `1` into `1.0`. A text diff of the two request bodies highlights both, yet thinking blocks replayed to the Claude API still verify. Neither difference is an edit for the preserved-thinking prefix check, which tests whether the conversation before each `thinking` block has changed, so neither should be reported as a cause of failure.